**Questions developers ask about `cma-server-admin login` (self-hosted Claude Managed Agents)**

`cma-server-admin login` signs a developer in to a self-hosted Claude Managed Agents server through the organization's OpenID Connect (OIDC) identity provider, and writes a profile for the `ant` CLI.

**Can I log in to a server over plain HTTP?**
Only if the host is `localhost`, `127.0.0.1`, or `::1`. Any other server URL has to start with `https://`. So `https://cma.example.com` qualifies, and `http://cma.example.com` doesn't.

**We use Microsoft Entra ID. Is the command different?**
It takes one extra flag. With Entra ID, the administrator registers `http://localhost/callback` as the redirect URI in place of the usual `http://127.0.0.1/callback`, and you add `-listen localhost:0` to the `login` command.

**Our provider insists on a port number in the redirect URI. What then?**
The administrator registers a URI with a fixed port, for example `http://127.0.0.1:8123/callback`. You add the flag that matches it, which for that URI is `-listen 127.0.0.1:8123`.

**How do I see the rest of the flags?**
Add `-h`:

```bash
./cma-server-admin login -h
```

**My token expired. Do I have to sign in again?**
Yes, unless the administrator has turned on renewal: run `login` once more. An administrator who wants the `ant` CLI to renew tokens adds `offline_access` to `login_scopes` in the issuer entry, the provider's block under `auth.issuers` in the server's settings file:

```yaml
login_scopes: [openid, cma-server.access, offline_access]
```